When a subpoena arrives, in-house counsel using Anthropic's Litigation Counsel Plugin can have it classified, examined for scope, burden and privilege, and paired with an objections framework and compliance plan by running `/litigation-legal:subpoena-triage [path]`. An incoming demand letter is triaged differently, with an options analysis, a cross-check against the portfolio and a hand-off to matter or demand intake, and its command is `/litigation-legal:demand-received [path]`.